Channels answer normally, yet direct messages to Claude in Slack don't work. With that pattern, start by sending `@Claude` a DM and seeing whether it asks you to link your account, which it does whenever the link is missing. Claude Tag runs one-to-one DMs on your own Claude account rather than the organization's agent, which makes a connected Claude account the first check.